Devon, an account manager at a machine shop, is handed a customer request with two problems. The finish for one part appears nowhere, and the revision for another is given one way in the email and another way on the drawing. He needs to know what to do about each.

The intake form in the claude-for-manufacturing plugin separates the two cases into different registers. A field that was never stated, like the finish, goes in `missing_register` and needs a question to the customer. A field stated contradictorily in two places, like the revision, goes in `ambiguous_register` and needs a decision. An ambiguous entry carries `values_found`, listing each value with its `source_ref`, so Devon can see both statements.

The intake form contract keeps the registers apart because these are different problems, and collapsing them into one list loses the distinction.